**If the user types "never mind, skip that" while an approval is pending, does the message cancel the call?**

Generally no. A Claude Managed Agents session created with async tools accepts a `user.message` at `requires_action` (the stop reason for a session that waits on your client), and a `system.message` can follow it in the same request. Except after some stops, though, that message neither answers nor cancels an open call, so your client still has to answer it, for instance by denying the approval.

Don't bundle the message with a `user.interrupt` to force the matter: the two in one request get a 400 at `requires_action`. Some other requests get a 400 there too, such as a `user.define_outcome`. A `user.message` also gets a 400 when the session is at its budget.